**Our old Claude Managed Agents client has an outbox that queues user messages until all pending tool calls are answered. Does it need to survive the move to async tools?**

You can drop that delay. In a Claude Managed Agents (beta) session created with `async_tools` set to `{"type": "enabled"}`, send the `user.message` when you have it, even if the session is idle at `requires_action` with calls still open.

Say a `deploy` tool is running on your side and the user asks for a release note. The agent can respond with the draft before the deploy's result arrives. That order is possible but not guaranteed, so don't build logic that relies on the response coming ahead of the call's result.